# Side by side: a chat window and a nightly summarizer share one Rust request

Two programs in the same codebase call Claude through the Claude API Rust SDK. Both take an SDK `client` and prepared request `params`, and both set the output limit by rebinding the params before handing them to `create_stream`.

**Program A, the chat window, shows text while it arrives.**

```rust
let params = params.max_tokens(64000);
let mut stream = client.messages().create_stream(params).accumulate().await?;
while let Some(event) = stream.try_next().await? {
    if let Some(text) = event.text_delta() {
        print!("{text}");
    }
}
let message = stream.final_message().await?;
```

**Program B, the nightly summarizer, has no reader watching.**

```rust
let params = params.max_tokens(64000);
let stream = client.messages().create_stream(params).accumulate().await?;
let message = stream.final_message().await?;
```

The loop is the real difference between them. `final_message()` serves both shapes on an accumulating stream, that is, a stream opened with `accumulate()` so that it builds the complete message. Program A awaits it after printing the deltas, and Program B awaits it immediately, having read no events.

Why would Program B stream at all if it displays nothing? Its `max_tokens` of 64,000 is the reason. Above 21,333, `create()` with the default timeout fails before sending, so the summarizer uses a stream purely as the route to one large, complete message.

Both programs end up holding the same kind of value, so they can report token usage with an identical line placed after `final_message()`:

```rust
println!("\n{} output tokens", message.usage.output_tokens);
```

The statement `let params = params.max_tokens(64000);` is also common ground. It shadows the earlier `params`, so the next line passes along the version that carries the limit.